**I'm new to Claude for Financial Advisors. A prospect sent a statement with no cost basis or fees on it. What goes in those cells of the analyst handoff?**

Each one gets the text "— not shown on file provided". The analyst handoff template in the plugin's prospect-intake skill, an internal document for the analysts building the prospect's proposal, uses that wording for six fields: custodian/provider, statement/export date, share quantity, value, cost basis and fees. The template's holdings row shows the pattern:

```
| [ticker/fund name] | [qty, or "— not shown on file provided"] | [$, or "— not shown on file provided"] | [$, or "— not shown on file provided"] | [$, or "— not shown on file provided"] |
```

Missing cost basis is also one of the flag types in the template's Data Quality Flags table.